# Tool types and tool names in the Claude Messages API: tool search and wait

The predefined tools in the `tools` array of `POST /v1/messages` have two identifiers. The `type` selects the tool definition. The `name` is how the model calls the tool and how the tool appears in `tool_use` blocks.

The two tool search tools show the distinction clearly, because each accepts a dated and an undated type for a single name:

| Tool | Accepted types | Name |
|---|---|---|
| BM25 tool search | `tool_search_tool_bm25_20251119`, `tool_search_tool_bm25` | `tool_search_tool_bm25` |
| Regex tool search | `tool_search_tool_regex_20251119`, `tool_search_tool_regex` | `tool_search_tool_regex` |

Both have the same four optional fields: `allowed_callers`, `cache_control`, `defer_loading` and `strict`. The `allowed_callers` array takes `"direct"`, `"code_execution_20250825"`, `"code_execution_20260120"` and `"code_execution_20260521"`. The web search and web fetch tools accept those same four values.

```json
[
  {
    "type": "tool_search_tool_regex_20251119",
    "name": "tool_search_tool_regex",
    "allowed_callers": ["direct"]
  },
  {"type": "wait_20261101", "name": "wait"}
]
```

The second entry is the wait tool, with type `wait_20261101` and name `wait`. The model calls it when a tool call is still running and nothing remains to be done until that call has a result. A `tool_use` block named `wait` does not pause anything on the server: the API itself does not wait, and the calling code decides when to send the next request. Its optional fields are `cache_control` and `max_wait_seconds`.